# One event, two clouds: a changed default key on Amazon S3 and on Google Cloud Storage

Enterprise Frontier Safeguards (EFS), a beta feature of Claude Platform, can use customer-owned storage: a bucket of your own that you register as External Storage, activate, and attach to a workspace through the Admin API. On both supported clouds, Anthropic looks at the bucket's default encryption key again at attach time, but the way forward after a change differs.

**Google Cloud Storage.** The setup file chooses the default key, and you shouldn't change it. Every attach compares the current default key with the one the bucket had at activation. A mismatch produces a 400 error whose `error.details.error_code` is `storage_verification_failed`, with an `encryption` check in `error.details.failed_checks`.

**Amazon S3.** Anthropic refuses the attach when the default key changed after activation and no workspace uses the bucket yet. What you can do next depends on how the IAM roles were made:

- *Roles from your own tooling* can move to another KMS key. You delete the External Storage, let every role except `media-erasure` use the new key, and allow Amazon S3 to call `kms:GenerateDataKey` in the new key's policy. S3 Inventory needs that permission to deliver its daily reports, and the key policy in the setup file grants it the same way. After that, you set the bucket's default encryption to the new key, register the bucket again, and activate it.
- *Roles from Anthropic's CloudFormation template or Terraform file* are set up for one key, with no supported way to use another.
- *Roles with fixed names*, such as `anthropic-efs-ingest`, rule out registering the same bucket a second time. Create a new bucket with the setup file.